Does an unusable result cost anything? When an application asks `claude-opus-5-6` for JSON through `output_config.format` and the response doesn't fit the schema, the request might still be billed. This outcome is uncommon, and models later than Claude 5.5 can signal it through a stop reason. Budgets for Claude API structured outputs should treat the rare unmatched-schema case as potentially billable.